**Q: My colleague gets a nice interactive panel with pictures when Claude opens a Claude Academy tutorial, and I only get text and a link. What am I doing differently?**

Your colleague is seeing the card produced by `show_content`, a Claude Academy connector tool that shows one course, lesson, tutorial, or use case. In apps that support it, the item appears as an interactive card in the conversation, with its images. Not every app can show the card; the others get the item's text and link, the same as the `get_content` reading tool. Wording matters too. Claude usually shows the card when you ask for the item itself, for example "Show me that lesson," and it may ask your permission first.